A treasury analyst downloaded three holdings spreadsheets last week, and every one shows exactly the same row of tabs. He cannot remember which file tracks change and which is a plain list of balances.

The tres-report-analyzer skill in the TRES Finance plugin for Claude Code covers this case. Three TRES reports share the tabs `By Asset`, `By Wallet`, `By Platform`, `By Position`, `Cost Basis` and `raw_data`, so the skill tells them apart by the columns in `raw_data`. A Previous Amount column means Balance Trends. No Previous Amount column means Asset Balances. Historical Balance columns, with Time Capsule enabled, mean Historical Balance Format.

The analyst can open each `raw_data` tab and read its headers. The distinction affects the review, since the skill adds a look at the largest movers by absolute change for Balance Trends.